Hiro, an IT administrator at a university library, works with `gcloud` on his laptop every day. The library's cataloguing agents run through Google Cloud, and he wants to look at their recent activity. A colleague's snippet for `api.anthropic.com` uses `$ANTHROPIC_API_KEY`, and Hiro wonders what to put in its place.

On Google Cloud (Anthropic managed), a request to List Sessions is authenticated with a Google Cloud access token sent as a bearer token. List Sessions is the beta Claude API endpoint that returns Managed Agents sessions. In curl, the token is printed by `gcloud` inside the header:

```bash
-H "Authorization: Bearer $(gcloud auth application-default print-access-token)"
```

The header name and the word `Bearer` match the colleague's snippet, but the value comes from `gcloud auth application-default print-access-token`. The double quotes let the shell run that command. Hiro sends the request to the `claude.googleapis.com` address that contains his project and workspace ID.